# How to load user and project configuration in a Python Agent SDK agent

Skills, hooks, and `CLAUDE.md` instructions written for Claude Code also work in the Claude Agent SDK, because both are built on the same foundation. These steps give a Python agent the configuration from your home directory and from the project.

**1. Choose the working directory.** The `cwd` option tells the SDK where to look for project-level inputs. Without it, the process's current directory is used. Pick the folder that holds `.claude/settings.json`, since the project `settings.json` loads from `<cwd>/.claude/` and the SDK does not fall back to parent directories for it.

**2. Check your user files.** The `"user"` source reads `settings.json`, CLAUDE.md, and `rules/*.md` from `~/.claude/`. It picks up skills from `~/.claude/skills/`, commands from `~/.claude/commands/`, and subagents from `~/.claude/agents/`.

**3. Name both sources in `setting_sources`.**

```python
from claude_agent_sdk import query, ClaudeAgentOptions, AssistantMessage, ResultMessage
import asyncio


async def main():
    async for message in query(
        prompt="Help me refactor the auth module",
        options=ClaudeAgentOptions(
            setting_sources=["user", "project"],
            allowed_tools=["Read", "Edit", "Bash"],
        ),
    ):
        if isinstance(message, AssistantMessage):
            for block in message.content:
                if hasattr(block, "text"):
                    print(block.text)
        if isinstance(message, ResultMessage) and message.subtype == "success":
            print(f"\nResult: {message.result}")


asyncio.run(main())
```

With `"user"` and `"project"` together, the agent has CLAUDE.md, skills, hooks, and permissions from both `~/.claude/` and the working directory's `./.claude/`. The third source, `"local"`, is not in the list, so it is not loaded.

**4. Run it.** The assistant's response prints to stdout, and a final result line follows once the run completes.